Looking through the server chart for a place to paste Azure credentials, a wind-farm monitoring team finds none. Its turbine-report agents run on self-hosted Claude Managed Agents on Azure Kubernetes Service and should call Microsoft Foundry through Microsoft Entra ID.

The Kubernetes server chart passes no AWS, Google Cloud, or Azure variables. The way to give the server a cloud credential there is the cloud's workload identity:

1. Create a service account that carries the cloud's workload identity annotation. The chart's `values.yaml` names the annotation.
2. Set `server.serviceAccountName` to that service account's name.
3. On Azure Kubernetes Service, also set `server.azureWorkloadIdentity` to `true`.

This team needs all three steps, while a team using AWS or Google Cloud workload identity needs the first two. A Docker Compose install works differently: there, each credential variable and file is passed to the server.